Jamf used Claude Cowork to turn a seven-facet performance review into a 45-minute guided self-evaluation, according to Anthropic's April 9, 2026 post "Making Claude Cowork ready for enterprise". After that, Jamf built similar workflows for two other areas: vendor reviews and incident response. Anthropic listed Jamf among its examples of how organizations use Cowork.